Picture a travel assistant on `claude-sonnet-5-5` whose trip planning is finished, so its `get_weather` tool should no longer be offered. Dropping the entry from the Messages API `tools` array looks natural, but `tools` leads the cached prefix, and changing it invalidates the whole conversation's prompt cache. The cache survives if `tools` is resent unchanged and a `role: "system"` message that references the tool is appended. This approach is in beta and needs a beta header, either `inline-tools-2026-09-15` or `mid-conversation-tool-changes-2026-07-01` according to platform. The block inside that system message is `tool_removal`.